A mislabelled export gets joined into the plant's dataset, which makes it more harmful than a file left unidentified. To guard against this, a guess based on a file's headers is treated as insufficient, and Claude must obtain the user's confirmation for every file, one at a time. The requirement is part of the export folder step in the `onboarding` skill of the Claude for Manufacturing plugin.